**Limits of turning off an artifact app setting**

Turning off a setting for Claude artifact apps (beta, Team and Enterprise plans) closes open apps and stops the programs they started, with some exceptions. An offline computer can keep its last organization setting. A program that an app started can keep running if it separated itself from the app, or when the user selects another organization. Limiting sign-in to listed organizations with `forceLoginOrgUUID` doesn't block an app installed before, which still opens.